# Questions and answers on the Zoom plugin's React caption example

These answers describe `LiveTranscription`, a React component for the Zoom Video SDK for Web from the video-sdk skill of the partner-built Zoom plugin in anthropics/knowledge-work-plugins.

**Which events does the component listen to?**
Two of them. A `useEffect` registers `client.on('caption-message', handleCaption)` for transcribed text and `client.on('caption-enable', handleEnable)` for captions being switched on or off.

**How are those listeners removed?**
The effect returns a cleanup function, and its calls to `client.off` use the very handler references that were registered:

```typescript
return () => {
  client.off('caption-message', handleCaption);
  client.off('caption-enable', handleEnable);
};
```

**What does that effect depend on?**
Its dependency array is `[client, transcriptionClient, interimMap]`: the SDK client, the live transcription client, and the Map of interim captions, meaning captions that are still being updated.

**In what order do captions appear?**
They appear by ascending timestamp. The list on screen is built by spreading the final captions in `transcriptions` together with the Map's values, then sorting:

```typescript
const allTranscriptions = [
  ...transcriptions,
  ...Array.from(interimMap.values()),
].sort((a, b) => a.timestamp - b.timestamp);
```

**Which speaking languages can a user pick?**
The dropdown has options for English, Spanish, French, German, Chinese and Japanese, each taken from the `LiveTranscriptionLanguage` enum, for example:

```typescript
<option value={LiveTranscriptionLanguage.Japanese}>Japanese</option>
```

**What happens when the selection changes?**
The handler reads `e.target.value as LiveTranscriptionLanguage`, keeps the result in component state, and then calls `await transcriptionClient.setSpeakingLanguage(language)` to tell the SDK which language is being spoken.